Some environments are not Node, and the default AWS credential provider chain is missing from them; Vercel Edge Runtime is one example. TypeScript or JavaScript code running there can still call the Claude API via AWS Bedrock by handing the client its own way of obtaining AWS credentials:

```js
import { AnthropicBedrock } from '@anthropic-ai/bedrock-sdk';

const customCredentialProvider = async () => {
  return {
    accessKeyId: 'your-aws-access-key-id',
    secretAccessKey: 'your-aws-secret-access-key',
    sessionToken: 'your-aws-session-token', // Optional, if using temporary credentials
  };
};

const client = new AnthropicBedrock({
  awsRegion: 'us-east-1',
  providerChainResolver: async () => {
    return customCredentialProvider;
  },
});
```

In the Anthropic SDK for AWS Bedrock, the `AnthropicBedrock` option that accepts this custom resolver is `providerChainResolver`.